Handing work to Claude in Slack can be done the same way one asks a colleague: mention @Claude with the request in a channel Claude has joined, and the work happens in that thread. People can do this, and so can agents. For that reason Anthropic Japan business development representative Shahboz Ibragimov says users have nothing new to learn after the workspace configuration is done. This arrangement, with Claude as a member of the Slack workspace, is called Claude Tag.